Forty minutes after seeing **Live** next to their connector in the Claude Console, the team behind a fitness-tracking service adds it from the listing. No prompt to create an account shows up, and they start searching their server logs.

Timing is the first thing to rule out. With sign-up from your connector, part of the signing in with Claude Beta Service, the **Continue with Claude** dialog box stays off for a listing until Anthropic turns it on. The **Sign-up with Claude** column in the connector's row, under **Connectors** on the OAuth app's **Settings** tab, shows the status. **Live** means the dialog box reaches users within about 2 hours. If Anthropic turned it on less than 2 hours ago, as in the fitness team's case, they should wait and try again.